# How to enable automatic model fallback in Claude Code on Bedrock, Agent Platform, and Foundry

Automatic model fallback re-runs a request that a safety classifier flagged on another model. On Amazon Bedrock, Google Cloud's Agent Platform, and Microsoft Foundry, Claude Code resolves fallback targets through your deployment's model IDs, so you need to supply them.

**1. Pin an Opus model.** Set `ANTHROPIC_DEFAULT_OPUS_MODEL` to an Opus model ID. Do this even when the session runs on Fable or Sonnet. Flagged requests that fall back to Opus use the version you name.

**2. Complete the step for your session's model.**

| Session model | What to do |
| :- | :- |
| Fable models | Set `ANTHROPIC_DEFAULT_FABLE_MODEL` to your Fable model ID |
| Opus 5 or later | Start the session with the full model ID, and put another Opus model's ID in `ANTHROPIC_DEFAULT_OPUS_MODEL` |
| Sonnet 5.5 or later | Start the session with the full model ID, and set `ANTHROPIC_DEFAULT_SONNET_MODEL` to another Sonnet model's ID |

For a Fable session, with placeholders in angle brackets:

```bash
export ANTHROPIC_DEFAULT_OPUS_MODEL="<your Opus 4.8 model ID>"
export ANTHROPIC_DEFAULT_FABLE_MODEL="<your Fable model ID>"
```

**3. Check the context window.** The fallback's window must be no smaller than the session's. On these three providers, Fable models, Opus 5 and later, and Sonnet 5.5 and later default to the 1M context window, so the fallback should default to 1M too. Opus 4.8 suits `ANTHROPIC_DEFAULT_OPUS_MODEL`, and Sonnet 5 suits `ANTHROPIC_DEFAULT_SONNET_MODEL`. The ID must be one that Claude Code can match to the model.

**4. Handle refusals.** A flagged request can still end with a refusal. In that case, change models with `/model` and retry.